**What exactly happens when I remove a tool in the Ruby tool runner?**

*Say Claude has just asked for my calendar tool and I remove it while handling that same message. Does the Anthropic Ruby SDK's beta tool runner still run that last call? And is the removal permanent?*

That call doesn't run. `#remove_tools`, used with the `inline-tools-2026-09-15` beta that you pass in `betas:`, stops the tool from being run straight away, so a call already made to it in the message you're handling gets the "not found" error result. The tool stays removed until you pass it to `#add_tools` again.

The method takes one or more tools, or their names:

```ruby
runner.remove_tools(find_free_slots)
runner.remove_tools("find_free_slots")
```

Server tools differ: removing one only tells the model.